**Marketplaces and the directory as plugin distribution channels**

Your own marketplace and the directory are the two channels for offering a Claude plugin to an audience wider than your organization. Both begin with the same preparation: the plugin goes into a Git repository as a folder. Once it is there, you share it through a marketplace of your own or through the directory. By contrast, **Share** and **Publish to org** on Team and Enterprise plans keep a plugin within the organization.